**`directory_connector.id`**

`directory_connector.id` is a field on request and block entries in the Connectors API, the Admin API's beta for Claude Enterprise (not available with HIPAA readiness enabled). Its value fills `{directory_connector_id}` in paths such as `/v1/organizations/connector_requests/{directory_connector_id}`. The other path variable, `{connector_id}`, takes a connector's own `id` instead. Any entry in this API that names a member includes three details about them: user ID, name and email address.